An engineering manager at a game studio wants a repeatable routine for hunting and repairing security bugs with a model, one she can put on a whiteboard. Anthropic's May 27, 2026 guide "Using LLMs to secure source code" offers the "find-and-fix loop", six steps distilled from the teams that were finding and fixing the most vulnerabilities:

1. **Threat model:** decide what counts as a vulnerability before scanning starts.
2. **Sandbox:** build an environment that isolates agents and proves exploits.
3. **Discovery:** have models look for vulnerabilities in the source code.
4. **Verification:** independently confirm which findings are actually exploitable.
5. **Triage:** deduplicate findings, assign severity and prioritize what needs fixing.
6. **Patching:** apply the fix, confirm the vulnerability is nullified and search for variants.

Anthropic says those teams converged on a variation of existing best practices. The guide describes running these steps with Claude Opus.